After a cost-cutting week, a firmware team's refactoring agent on Claude Sonnet 5 got cheaper and worse. It edits one file, skips the call sites, and declares the job finished. Someone had turned every Claude call down to the thriftiest setting, copied from the company's chat widget.

That setting is the effort parameter, sent as `output_config.effort` on Messages API requests. Higher levels spend more tokens for more capability, and agentic coding and complex reasoning are the workloads that benefit from them. Effort also shapes tool use: lower levels tend to make fewer tool calls.

On Claude Sonnet 5, `high` is the default on the Claude API and suits complex reasoning, coding and agentic tasks. `xhigh` is for the hardest coding and agentic tasks, while `low` suits chat and non-coding uses. The team should restore `high` and evaluate `xhigh` on its toughest refactors.